A developer trying to speed up a Claude API call may ask whether the prompt could be shorter or cleaner. The first step is to look at what the prompt holds, what could go, and which part of the wait a shorter prompt would move. When the wording really is the thing to change, the task becomes finding instructions that have gone out of date, appear more than once or conflict. The pattern tables and keep list for that search belong to `prompt-audit`, a subcommand of the `/claude-api` skill.